**Delivery of Linked billing emails**

Emails in Linked billing (Claude Platform, beta) cover linking, some connection endings and spend caps, and they come from Anthropic with no guarantee of being sent or delivered. Some organizations receive none at all. An app should notify the customer directly each time it unlinks them. It also shouldn't depend on email to let customers know that they're linked.